# Design note: the v2 MCP client runtime in Claude Code

**Scope.** The client runtime is the part of Claude Code that connects to MCP (Model Context Protocol) servers. From v2.1.323 onward, every such connection goes through the v2 runtime, which is built on MCP TypeScript SDK 2.x and supports protocol revision 2026-07-28.

The behaviors below apply outside compatibility mode. That mode starts when Claude Code is launched with `MCP_SDK_GENERATION=v1`, and it uses the earlier handshake and weaker sign-in checks.

**Revision negotiation.** Claude Code asks three kinds of server whether they support revision 2026-07-28: HTTP servers, stdio servers, and claude.ai connector servers. It uses the revision with those that support it, while other servers connect with the handshake that predates it. Anthropic can also hold a particular server on the earlier handshake, or keep it off its notification stream, through a feature flag that Claude Code fetches.

**Issuer check.** During an MCP OAuth sign-in, an authorization response that names an unexpected issuer causes the sign-in to fail.

**Token endpoint check.** Claude Code sends MCP OAuth credentials only to a token endpoint that meets one of these conditions:

- It is served over HTTPS.
- It is at `localhost`, `*.localhost`, `127.0.0.1`, or `::1`.

A token endpoint that uses `http://` at any other address fails sign-in. A device on your local network is a typical case.

**Cost of compatibility mode.** With `MCP_SDK_GENERATION=v1` set, both OAuth checks are relaxed. A sign-in can then complete during an authorization server mix-up attack, and credentials can cross the network unencrypted, so remove the variable once your servers work without it.